`include_inherited` is an optional Boolean argument of the `anthropic_beta_claude_tag_slack_workspaces` data source in the Anthropic Terraform provider (public beta). It decides what each returned workspace's `settings` attribute contains. With `true`, `settings` shows what applies in the workspace after the organization's Slack defaults are taken into account, and every member of `sources` names the settings level a value comes from. With `false`, or when the argument is omitted, `settings` shows what the workspace itself stores.

```hcl
data "anthropic_beta_claude_tag_slack_workspaces" "effective" {
  include_inherited = true
}
```